`x-zm-signature` and `x-zm-request-timestamp` are the two request headers used by the webhook verification pattern in the partner-built Zoom plugin's authentication guide (anthropics/knowledge-work-plugins). The `x-zm-request-timestamp` header supplies the timestamp that goes into the signed message. The `x-zm-signature` header holds the value to be checked, and the request counts as valid only if it equals the expected string, which is `v0=` followed by the hex HMAC-SHA256 digest.

```javascript
const message = `v0:${req.headers['x-zm-request-timestamp']}:${JSON.stringify(req.body)}`;
const signature = crypto
  .createHmac('sha256', secret)
  .update(message)
  .digest('hex');

const expected = `v0=${signature}`;
return req.headers['x-zm-signature'] === expected;
```